A script that sends the same add request twice for one workspace and one telemetry destination leaves the Claude API's workspace list unchanged on the second try. The response to the repeat is the existing entry for that workspace. This is how the beta endpoint `POST /v1/organizations/telemetry_destinations/{destination_id}/workspaces/{workspace_id}`, named Add a Telemetry Destination Workspace, treats any workspace that is already listed.